A property-management app has an agent that assembles maintenance reports using tools on the company's servers. Its notification endpoint does all the agent's queued work before replying, and deliveries keep timing out.

The cause is the placement of the drain. In a Claude Managed Agents self-hosted sandbox, a `session.status_run_started` webhook can wake your worker, which then drains the work queue by claiming and handling items until none are left. A session run outlives the webhook delivery timeout, so the HTTP handler must not `await` that drain. Acknowledge the delivery and let the drain run as a background task. With the Python SDK, where `drain()` is your polling coroutine:

```python
async def handle(raw: bytes, headers: dict[str, str]) -> dict:
    event = client.beta.webhooks.unwrap(raw.decode(), headers=headers)
    if event.data.type != "session.status_run_started":
        return {"status": "ignored"}
    asyncio.create_task(drain())  # not: await drain()
    return {"status": "accepted"}
```

Keep the process alive until the drain completes.